**Can one script serve as both the process wrapper and the shell prefix?**

*We already have a working `CLAUDE_CODE_SHELL_PREFIX` wrapper, and I'd love to avoid writing another one. Can I reuse it for `CLAUDE_CODE_PROCESS_WRAPPER`? They look like the same idea to me.*

A launcher written for one of these Claude Code variables doesn't work as the other, in either direction. They deliver the command in different shapes:

* `CLAUDE_CODE_PROCESS_WRAPPER` supplies separate argv tokens, which the launcher runs with `exec "$@"`.
* `CLAUDE_CODE_SHELL_PREFIX` supplies a single shell-quoted string in `$1`, which the wrapper re-evaluates.

Their targets differ as well. The first covers Claude Code's own processes, and the second covers shell commands Claude runs for you, like Bash tool calls and hooks. Write a launcher specifically for the process wrapper, which needs v2.1.208 or later and is ignored on Windows.